Marisol runs the books for a landscaping company and has a tiring habit. She copies blocks of cells into a chat window in her browser, reads the advice, then switches back to her workbook and types the changes by hand. Rows get lost along the way, and the chat never sees the other tabs.

Claude in Excel removes that round trip. It works directly inside the spreadsheet through a sidebar, where it reads the workbook's data and makes changes through conversation. Marisol installs it from Microsoft AppSource, opens her workbook, and brings up the sidebar with Ctrl+Alt+C on her Windows machine (Ctrl+Option+C on a Mac). She then types what she wants in plain words, such as a new calculation column or a chart, and Claude builds it in the sheet itself.